**Key rotation for the Claude API**

Key rotation is the practice of creating new Claude API keys and deactivating the old ones. Anthropic recommends doing it regularly and on a consistent schedule, and gives every 90 days as an example interval. The routine helps minimize the potential risks if a key is ever compromised, which matters because a person who obtains and uses a Claude API key incurs charges on the owner's Claude Console account.